**Migration checklist: adding async tools to an existing Claude agent**

Suppose you run an agent on the Claude Messages API and want to convert its slow tools to async tools, whose calls can keep running and deliver results later. A running result reports on a call that is still in progress, a late result arrives later in the conversation, and the wait tool is the entry in `tools` that Claude calls to wait on running work. Check these items before you start.

1. **Find the code that drives the loop.** If an SDK tool runner executes your tools today, it has to be replaced for this agent. The tool runner is not available with async tools, so you call the Messages API directly and write the async tool loop yourself.

2. **Separate the batch traffic.** Batch processing is not available with async tools. Any batched request that carries the wait tool or `status` ends with an `errored` result, so a shared request template must omit both when it feeds a batch.

3. **Roll out at conversation boundaries.** Inserting the wait tool into a conversation already underway changes `tools`, and that change invalidates the prompt cache. Declare the wait tool on the first request of each conversation.

4. **Inventory the remaining features.** Mid-conversation tool changes are supported alongside async tools. Message threads and server-side fallback are supported with limits, so an agent that depends on either needs its own review. Inference hooks are available only to Claude Enterprise organizations.